`$defs` is where a schema generator such as Pydantic may factor out parts of an MCP tool's schema. Claude Managed Agents (beta) needs those parts inlined before the tool is declared as a custom tool, because the custom tool's `input_schema` rejects reference keywords such as `$ref` anywhere in the schema. The case comes up when a self-hosted sandbox worker wraps an MCP server's tools.